**Which setting to change first when results are weak or slow**

Rosa, a credit analyst, has two complaints. The investment memo Claude drafted feels shallow, and when she only wants to brainstorm section titles, she would like faster replies. Her instinct in both cases is to swap models.

In Claude, the effort level is the first thing to adjust. For the memo, Rosa starts with her default model. If the memo falls short, she raises the effort level, and she switches to a more capable model only if it still falls short. For quick jobs like brainstorming or simple formatting, the order is mirrored: she lowers the effort level first, then tries a less capable model if she still wants faster answers. Both the model and the effort level are changed in the model menu, next to the send button.